A research manager imagines splitting a job among several agents, with one directing the work and others handling narrower parts, and she asks her engineer whether that arrangement can be written as infrastructure code. The engineer finds a ready model in the Anthropic Terraform provider's repository, anthropics/terraform-provider-anthropic. Its Claude Managed Agents example `multi-agent-team`, in `examples/managed-agents/multi-agent-team/`, creates a coordinator agent with two specialists.

The example is a complete configuration, so it can be copied and run. It needs an API key or profile for the target workspace. With that credential in place, the engineer runs:

```bash
cd examples/managed-agents/multi-agent-team
export TF_VAR_organization_id="<organization ID>" # `ant auth status` shows it
terraform init
terraform apply
```

Because the provider is beta pre-release software, Anthropic notes that breaking changes may later require updates to the configuration.